**Seeing why a ticket went to a certain team**

Arjun supervises a help desk where a script asks a model for a team name and nothing else. When a ticket ends up somewhere odd, he has no explanation to look at.

The `route` function in the Claude Cookbook notebook "Basic workflows" (Anthropic, December 19, 2024), a Python sample that sends each input to a specialized prompt, uses chain-of-thought in its selector prompt. The model is asked to explain its reasoning first and give its choice afterwards, in this format:

```
<reasoning>
Brief explanation of why this ticket should be routed to a specific team.
Consider key terms, user intent, and urgency level.
</reasoning>

<selection>
The chosen team name
</selection>
```

The function extracts both tags separately, printing the reasoning under "Routing Analysis:" and then the selected route. Arjun can adopt the format to read an explanation beside each choice, keeping in mind that the notebook is not production code.